**Code review: a diagnostic snippet for a Docker Compose MCP tunnel**

The proposed snippet, for a Claude Enterprise MCP tunnel whose tunnel client won't connect:

```bash
cd ~
docker compose exec tunnel-client /tunnel-client doctor \
  --config /etc/tunnel-client/config/tunnel-client-config.yaml
# all checks pass => client is fine
```

**Directory and path.** Docker Compose commands run in the install's deployment directory, and that `--config` value is the Helm path. The Compose form is:

```bash
docker compose exec tunnel-client /tunnel-client doctor --config /etc/tunnel-client/config.yaml
```

**Missing branch.** Add a note for a `tunnel-client` container that isn't running: read `docker compose logs tunnel-client` and look its error up among the tunnel client errors.

**The comment is wrong.** The built-in `doctor` command tests DNS, TCP, TLS and the `local proxy`, yet it passes when the tunnel is at capacity and when the log shows `exceeds limit 100`. A clean run should send the reader to those two causes.

**Say what a failure means.** I suggest three lines:

- A DNS or TCP failure means comparing the firewall rules with the stack's outbound connections.
- A TLS failure also points to the firewall, unless a forward proxy intercepts TLS. In that case, apply the fix for `certificate signed by unknown authority`.
- A `local proxy` failure means looking up the error from the proxy's logs among the proxy errors, and confirming that `proxy.url` in `config/tunnel-client.yaml` is `http://mcp-proxy:8080`.

**Worth adding.** The same file has a `servers` setting, where the connector URL's subdomain must appear. Also state that a research preview tunnel needs release 3.0.0 or later for these steps.